Claude for Outlook can take up to 72 hours to appear for everyone after an administrator deploys it from the manifest file. The manifest file is what an IT administrator uploads in the Microsoft 365 Admin Center when deploying from the store does not work, and the wait follows selecting Finish deployment. People may also need to restart Outlook before the add-in becomes visible to them.